# Worked example: moving a budgeted Sonnet 4.6 call to Claude Sonnet 5.6

A developer has a Python SDK script that gave Claude Sonnet 4.6 a thinking budget of 10,000 tokens. The first attempt changes only the model ID:

```python
response = client.messages.create(
    model="claude-sonnet-5-6",
    max_tokens=16000,
    thinking={"type": "enabled", "budget_tokens": 10000},
    messages=[{"role": "user", "content": "..."}],
)
```

Claude Sonnet 5.6 doesn't accept budgets, and the Messages API answers with status 400:

```text
"thinking.type.enabled" is not supported for this model. Use "thinking.type.adaptive" and "output_config.effort" to control thinking behavior.
```

Following the message, the developer selects adaptive thinking, where the model decides when and how much to think, and adds an effort level. The response code now branches on block `type`, because Sonnet 5.6 can place `thinking` blocks first and `content[0].text` would break in that case.

```python
response = client.messages.create(
    model="claude-sonnet-5-6",
    max_tokens=16000,
    thinking={"type": "adaptive"},
    output_config={"effort": "medium"},
    messages=[{"role": "user", "content": "..."}],
)

print(f"Stop reason: {response.stop_reason}")
for block in response.content:
    if block.type == "text":
        print(block.text)
```

Which level equals 10,000 tokens? None does by rule, as budgets have no fixed mapping to effort. The developer begins at `medium` and compares one or two more of `"low"`, `"high"`, `"xhigh"` and `"max"`.

Each test run prints the stop reason. Thinking on Sonnet 5.6 is billed as output and draws from the same 16,000-token `max_tokens` limit. A run that shows `max_tokens` as its stop reason and prints no text hit the limit before the answer began.